**`onSharedAudioRawDataReceived`**

`onSharedAudioRawDataReceived(AudioRawData* data)` is the Zoom Video SDK for Windows callback for screen share audio. It belongs to the `IZoomVideoSDKDelegate` interface and delivers the audio of shared content in an `AudioRawData` object, the SDK's container for raw PCM samples. That audio is separate from participant audio. The Zoom plugin's raw audio capture guide shows the override like this:

```cpp
void onSharedAudioRawDataReceived(AudioRawData* data) override {
    // Audio from shared content
    // Separate from participant audio
}
```